A Go service that writes annual reports for a hiking club raised `MaxTokens` to 40,000 for Claude Opus 5 and got an error. The developer concluded that Claude's limit was lower than advertised and began splitting each report into chapters.

The splitting is unnecessary. Claude Opus 5 allows 128K output tokens, and the refusal comes from the SDK. The Python, TypeScript, Go, Ruby and Rust SDKs refuse a non-streaming request whose `max_tokens` (`MaxTokens` in Go) is over 21,333. The Claude API itself has no such rule. Streaming the request avoids the refusal, and a service that wants the whole report at once can still get one complete message from the stream. If a report needs more than about 32,000 tokens of thinking, batch processing is the better route, because such requests can hit timeouts and connection limits.